Answering Claude's clarifying questions and approving an ordinary tool call use the same return type in the Python Claude Agent SDK; only the input differs. Inside the `can_use_tool(tool_name, input_data, context)` callback, an `AskUserQuestion` call gets a dict with `"questions"` and `"answers"`, while a tool approved as-is gets its own `input_data` back. In both cases the value goes into the `updated_input` argument of `PermissionResultAllow` from `claude_agent_sdk.types`.

```python
# AskUserQuestion
PermissionResultAllow(
    updated_input={"questions": input_data.get("questions", []), "answers": answers}
)

# another tool, unchanged
PermissionResultAllow(updated_input=input_data)
```